**Q: A partner team sent us saved Claude Sonnet 5.6 transcripts, thinking blocks included. Can we continue them from our own account? I assumed a transcript was portable.**

The thinking blocks aren't portable between unrelated accounts. These blocks, which carry Claude Sonnet 5.6's reasoning from earlier turns, work only in the account that produced them or in an account linked to it. If your account is neither, the API drops the blocks from the request, so the model continues without that earlier reasoning.

To keep the reasoning, replay each stored conversation through the account that created it. Check any replay tooling built for Claude Sonnet 5, Sonnet 4.6, Sonnet 4.5, Sonnet 4 or Haiku 4.5 for this when you migrate it to Claude Sonnet 5.6.